**Images in a Kubernetes upgrade of self-hosted Claude Managed Agents**

The images for an upgraded Kubernetes deployment of self-hosted Claude Managed Agents are built from the new release's archive and pushed to your registry. Tag them with that archive's release number, such as 0.20.0. The old sandbox image is still needed after the new ones are pushed. Some existing sessions keep using it, so leave it in the registry.